Not having to choose where a task goes was the point of a change Anthropic announced on September 16, 2026. A short question and a bigger job, like a report due at noon, could from then on be brought to the same place, and the work would continue after the user's laptop was shut. The change was the merger of chat with Claude Cowork, Anthropic's previously separate space for larger work, into a single Claude.